**Q: For Claude Code, is adding a skill really just a matter of putting a SKILL.md in the right folder?**

Yes. Anthropic's November 19, 2025 guide to creating Skills says to create a `skills/` directory in your plugin or project root and add skill folders containing SKILL.md files. SKILL.md is the file that holds a skill's name, description and instructions. The guide's example structure is:

```
my-project/
├── skills/
│   └── my-skill/
│       └── SKILL.md
```

Here the skill folder `my-skill` sits inside `skills/`, giving the path `my-project/skills/my-skill/SKILL.md`. The guide says Claude discovers and uses these skills automatically when the plugin is installed.